**Worked example: one company's Claude for Work account**

A design firm creates a Claude for Work account on the Team plan. Claude for Work is a commercial product from Anthropic, and everything below would hold on the Enterprise plan too. The firm is the customer and the data Controller, the party that directs how its Users' data is handled. Anthropic is the Processor, acting on the firm's behalf. Four questions come up during the rollout.

*A new designer joins. Who decides whether she becomes a team member?* The firm decides. Control over team membership belongs to the customer, and the customer is also the one that instructs Anthropic on how submitted data can be used.

*She drafts project briefs with Claude. What does Anthropic do with that text?* It processes her submissions only as the firm has instructed, and for the purpose of providing the Claude service.

*The firm later wants a copy of the conversations about a finished project. Is that allowed?* Yes. A Team or Enterprise customer may access and export data submitted by its Users, such as conversation history, so the designer's conversations are available to the firm.

*A manager asks whether the briefs will be used to train Anthropic's models.* They will not, unless the firm chooses to participate in Anthropic's Development Partner Program. Data shared through Anthropic's commercial products is kept out of model training apart from that choice. The same rule would cover data the firm sends through the Anthropic API, which is also a commercial product.